**I assumed a retired Claude model would return some special "gone" or "deprecated" status. What should my monitoring watch for?**

Watch for 404. A Claude API request that names a retired model ID fails with 404 Not Found, error type `not_found_error`.

The same status covers other problems, so an alert on 404 needs a little diagnosis. A request sent to an invalid API endpoint also returns 404, as does a typo in the model ID or a model that exists but isn't available to your organization. When the alert fires, check the URL path as well as the `model` value. Call `GET /v1/models` to see which models your organization can use, and update the ID if yours is missing. Retrying does not help, since 404 is not retryable.